**Q: Just to confirm: with the Zoom Video SDK in Unity, my own game comes up with the session identifier, and it isn't a credential I copy from Zoom Marketplace?**

Correct. The Video SDK Unity reference in the Zoom Plugin, a partner-built Claude plugin kept in the GitHub repository anthropics/knowledge-work-plugins, gives the origin of `VIDEO_SDK_SESSION_NAME` as "Generated by game/app workflow".

That variable serves as the session/topic identifier. In the reference's Required column it is marked "Runtime", whereas `ZOOM_VIDEO_SDK_KEY`, `ZOOM_VIDEO_SDK_SECRET` and `VIDEO_SDK_TOKEN_ENDPOINT` are marked as required. Only the key and the secret are listed as coming from Zoom Marketplace.